To keep a security report in git history after a Claude Security plugin scan in Claude Code, the user removes the `.gitignore` inside the report directory and then commits the report as an ordinary file. That `.gitignore` exists to stop an accidental `git add` from pulling a report or a suggested patch into a commit. No working files from the run are left to commit by mistake, since the plugin clears them away after writing the report.